**CA fingerprint comparison in the Claude Enterprise MCP tunnel cleanup: what do I actually do with the result?**

It settles whether your corrected install's certificate authority (CA) stays on the wrong tunnel, the one involved by mistake in a domain or ID error. There are two outcomes:

- **Match:** another install on the wrong tunnel prints the same fingerprint as yours. Keep the CA there, because revoking a CA that's in use fails that install's requests immediately.
- **No match:** have an Owner revoke the CA with your install's fingerprint on the wrong tunnel's page.

The comparison has to cover the wrong tunnel's stopped installs as well as its running ones. For research preview tunnels, this procedure holds only on release 3.0.0 or later.